DataGrail, a privacy operations plugin in the Claude marketplace, is built on what its listing calls a "No-Compromise" architecture. According to the listing, the plugin ensures three things on that foundation: single-tenant isolation, human-governed actions and zero training on customer data. These assurances are the listing's own claims, and they appear beside the tagline "Secure, production-ready AI orchestration for privacy."